Aisha runs an overnight agent that reorganizes a photo studio's project folders. Nobody is awake to answer prompts, so she lets it act freely, but she wants certain delete commands blocked no matter what else approves them.

Deny rules in the Claude Agent SDK fit this. When a deny rule from `disallowed_tools`, or from a settings file the SDK loads, matches a tool call, Claude Code denies the call and doesn't invoke `canUseTool`, the app's approval callback. The denial holds even in `bypassPermissions` mode and even when a hook returned `allow`.

In Python:

```python
disallowed_tools=["Bash(rm *)"]
```

`Bash` stays available, and calls matching `rm *` as written are denied in every permission mode. Other `Bash` calls, including `/bin/rm`, fall through to the permission mode. In TypeScript the option is `disallowedTools`.